The `read:compliance_activities` scope on a Compliance Access Key is what grants access to the Access Transparency transparency log (beta), Anthropic's append-only, signed record of an organization's Access Transparency events. The Compliance API Activity Feed uses this same key and scope. The log has no permission of its own. A key that reads an organization's Activity Feed, whether it belongs to that organization or to its parent, also reads the entire log. That includes the event fields stored in entry bundles, the batches of leaf bytes that hold the committed events.